Some MCP servers that an administrator deploys to Claude Desktop on 3P devices require authentication, so setting it up follows creating the managed server's entry. If users should sign in, the method is OAuth sign-in. If a token has to travel in a request header, an executable can print the headers as flat JSON, and that executable is called a headers helper. The third choice is a TLS client certificate.